**Slash commands and skills in Claude Code**

A slash command is an instruction typed with a leading `/`, such as `/init`. Several Claude Code releases in April 2026 changed who could run these commands, what they were called, and how skills were listed.

The largest shift came in version 2.1.108, on April 14, 2026. Built-in commands like `/init`, `/review` and `/security-review` became discoverable by the model, which could invoke them through the Skill tool. Those commands were therefore open to the model as well as to the person at the keyboard.

Names became more forgiving over the same two days. An alias is a second name for one command, and two were added: 2.1.105 (April 13, 2026) pointed `/proactive` at `/loop`, and 2.1.108 pointed `/undo` at `/rewind`. For names that match nothing, 2.1.108 made Claude Code suggest the closest existing command. That suggestion belonged to a wider cleanup of error messages, which also separated server rate limits from plan usage limits and attached a status.claude.com link to 5xx and 529 errors.

Skill authors gained room in 2.1.105. Each skill has a description, and the listing of that description had been capped at 250 characters. The release raised the cap to 1,536 characters. A 900-character description, too long for the old cap, fit under the new one. For descriptions that were still truncated, the release added a warning at startup.